**Q: I saw Qualified Health listed as a Claude customer. They're using it for insurance billing and claims, right?**

That isn't the use Anthropic describes. In Anthropic's case study summary, Qualified Health uses Claude to identify patients who qualify for life-saving treatments but who would otherwise go undetected. The work is about finding eligible patients who are being missed. Qualified Health co-founder Justin Norden, MD, is quoted on Anthropic's healthcare solutions page saying that safety is non-negotiable in healthcare and that Anthropic has been a clear leader in building models with strong safety foundations.